The founder of a coffee roastery finds another shop using her brand name and her bag artwork. Her lawyer needs to know exactly what she owns before anyone writes an angry letter.

Step 1 of send mode in the cease-desist skill, part of Anthropic's ip-legal plugin in the claude-for-legal repository, starts there. After `/ip-legal:cease-desist --send`, it asks in one batch which IP right is being asserted. For a trademark, it asks whether it is registered and where (USPTO, EUIPO, UKIPO or a national office), with registration number and classes, or whether it is common-law-only, with first-use date and geographic scope. For a copyright, it asks for title, registration number and date, or whether it is unregistered. If both apply, each is identified. Registered rights are cited by number, and common-law rights get a first-use evidence paragraph.